Claude Models on Google Cloud (Anthropic managed) and Claude Platform on AWS authenticate Compliance API calls in their own way. On these two platforms, a caller uses the platform's credentials instead of a key. The key types otherwise used with the Compliance API, the Compliance Access Key and the Admin API key, are not the method there.